During a busy sale, an operations lead at a fashion retailer hears two complaints about failed checkouts. He needs to know whether these are stray cases or whether a larger share of payments is failing right now.

The figure that answers him is the transaction success rate, and Pine Labs Payments Assistant can check it. The plugin connects Claude to a Pine Labs merchant account, and its performance monitoring reports the merchant's transaction success rate over a recent window. He asks Claude in plain language how the success rate looks and gets the answer without opening a dashboard. The plugin lists a tool named `get_merchant_success_rate`. If one of the complaining customers' transaction IDs is available, the same plugin can search that transaction by ID and show its full status.